**Q: I keep seeing "plugins" mentioned for Claude Code. What is a plugin, exactly, and how do I get one?**

A plugin is an installable collection of skills, commands, agents and hooks for Claude Code. That definition comes from the plugins reference of the claude-automation-recommender skill, which is part of the claude-code-setup plugin in the GitHub repository anthropics/claude-plugins-official. A plugin therefore packages several kinds of automation together and installs them as one unit. You add one with the `/plugin install` command followed by its name:

```bash
/plugin install <plugin-name>
```

For example, `/plugin install commit-commands` installs the official commit-commands plugin, which provides the `/commit` and `/commit-push-pr` commands for Git workflows.